**How does self-hosted Claude Managed Agents authenticate to the mail server? I need to wire up credentials on Docker Compose.**

With a name and a password. `mail.username` (`CMA_MAIL__USERNAME`) is the name that the server signs in with, and `mail.password` (`CMA_MAIL__PASSWORD`) is the password for that name. There's no default for either, and you set both or neither: one alone leaves the server unable to send email, and in some cases unable to start.

The name goes in the settings file:

```yaml
mail:
  host: smtp.example.com
  from: cma-server@example.com
  recipients:
    - alerts@example.com
  username: mailer
```

The password is environment only, so it goes in `.env`, in single quotes:

```text
CMA_MAIL__PASSWORD='your-password'
```